**Q: Suppose `/claude-api latency-optimize` makes four edits and I dislike the third. Am I stuck untangling one big commit?**

You shouldn't be, because there is no commit to untangle. The claude-api skill's latency workflow leaves its edits uncommitted and applies them one change at a time, or each as its own patch, so that any single one can be reverted alone. Dropping the third leaves the other three in place.

Treat all four as proposals until they're measured: an edit sitting in your working tree doesn't mean it has been shown to shorten the wait on your Claude API workload. Your git state is protected as well, since the workflow doesn't commit or switch branches without asking you first.